**Q: The report from the claude-agent-sdk-demos `/fact-check` command gives a confidence percentage at the top, doesn't it?**

Not a percentage. The output template of the `/fact-check` command in the research agent of Anthropic's claude-agent-sdk-demos repository expresses confidence as one of three levels: HIGH, MEDIUM or LOW. The report is titled "FACT CHECK REPORT," and its header carries three fields:

```
Claim: [Original claim]
Verdict: [TRUE / FALSE / PARTIALLY TRUE / MISLEADING / UNVERIFIABLE]
Confidence: [HIGH / MEDIUM / LOW]
```

The Claim field repeats the original statement, the Verdict field holds one of the five verdicts, and the Confidence field holds one of the three levels. The summary, analysis, sources and context sections come below this header.